**How an application processes MCP resources**

A resource in the Model Context Protocol (MCP) is data that a server exposes for use as model context. The AI application accesses that data directly and decides how to use it. It can select only the relevant portions, search the data using embeddings or keywords, or pass the raw data straight to the model. In a travel planning example, the application retrieves calendar data, weather information, travel preferences and past trips, and provides them to the model.